**Design note: failure handling and tracing in a Claude evaluation harness built on the OpenAI SDK**

*Context.* The harness sends one prompt set to several Claude models through the Claude API's OpenAI SDK compatibility layer, which lets an official OpenAI SDK call Claude for testing. This note records what the harness logs and what it bases decisions on.

*Errors.* The layer keeps its error format consistent with the OpenAI API, while the detailed wording differs from OpenAI's. The harness writes message text to its log for debugging and never chooses an action by matching that text.

*Pacing.* The scheduler depends only on headers with full support: `retry-after`, the remaining counts in `x-ratelimit-remaining-requests` and `x-ratelimit-remaining-tokens`, and the reset values in `x-ratelimit-reset-requests` and `x-ratelimit-reset-tokens`.

*Tracing.* Each log row stores two identifiers. One comes from the `x-request-id` header, which holds the Claude API request ID and takes the place of `request-id`. The other is the `id` field in the response body. The row also keeps `object`, `created` and `model`, as these four top-level fields are fully supported. The `model` value lets results be grouped by the model that produced them.

*Dropped columns.* The log schema has no columns for `openai-version` or `openai-processing-ms`, because the Claude API returns neither header. No change is planned for `authorization`, which the layer fully supports. The client is configured with a Developer API key from the Claude Console and the base URL `https://api.anthropic.com/v1/`.